A nonprofit's part-time web developer has downloaded Anthropic's Claude Financial Data Analyst quickstart and installed its dependencies. Now she is looking at the folder and wondering where her secret key goes and how to get the app on screen.

The key belongs in a file named `.env.local`, which she creates in the root directory. It contains one line, where she replaces the placeholder with her own Claude API key:

```env
ANTHROPIC_API_KEY=your_api_key_here
```

The app reads the key from there for its Claude integration. With the file saved, she starts the development server:

```bash
npm run dev
```

To see the result, she opens http://localhost:3000 in her browser. These are the last two of the four installation steps in the project's README, coming after cloning the repository and running `npm install`.